**Q: My desktop alert hook is set up in Claude Code, but how do I make it go off on purpose so I know it works?**

Create a situation where Claude has to ask your permission. The `Notification` hook event fires when Claude is waiting for input or permission, so these steps exercise it:

1. In the Claude Code CLI, press `Shift+Tab` until the status bar shows `⏸ manual mode on`.
2. Ask Claude to do something that requires permission.
3. Switch away from the terminal.

A desktop notification should arrive. If you still have the `/hooks` browser open from checking the configuration, press `Esc` first to get back to the CLI.